**Server errors in Claude Code: where they originate**

Server errors in Claude Code mostly come from the inference provider. On the Anthropic API that is Anthropic's service. On Amazon Bedrock, Google Cloud's Agent Platform, Microsoft Foundry or a custom gateway, it is the service behind that provider's endpoint. Two errors in this group also cover causes on your side: "Auto mode cannot determine the safety of an action" and "Agent terminated early due to an API error". Examples are an Amazon Bedrock account that can't invoke the classifier model and a subagent that hit a usage limit.